**`session.error` in an async-tools loop**

`session.error` reports an error in a Claude Managed Agents session, with the text in `event.error.message`. In a session with async tools, where the agent writes scripts that call its tools and keeps working while the calls run, this event shouldn't end the client's read loop. Those scripts can stay open after it. A Python handler logs the message and moves to the next event:

```python
if event.type == "session.error":
    print(f"Session error: {event.error.message}")  # log only; keep reading
```